A game studio's IT lead, Devon, has switched off certain built-in tools and limited which directories Claude may use. Now the programmers want to work on a rendering server over SSH, and Devon wonders whether he has to recreate every restriction there by hand.

In a Claude Desktop SSH remote session, where Claude Code runs on the remote host, these settings reach the host:

* Telemetry: `disableEssentialTelemetry` and `disableNonessentialTelemetry`
* Tools and permission modes: `disabledBuiltinTools`, `builtinToolPolicy`, `autoModeEnabled` and `disableBypassPermissionsMode`
* Files and folders: `allowedWorkspaceFolders` and `blockReadsOutsideWorkingDirectories`

The two folder settings are evaluated on the host, so Devon lists the folders that programmers use on the rendering server. One check remains: if that server has its own Claude Code managed settings, they take precedence over the Claude Desktop policy.